**Prompt review: asking Claude Cowork for a role spec**

A hiring manager submitted this prompt for Claude Cowork:

```
Write a role spec for a Senior PM, Growth.
```

**Comment 1: it offers only a job title.** A spec written from this would be guessed from the title. Ask to be interviewed first. The words "walk me through the intake" make the conversation the deliverable, and the spec is then assembled from what you actually answer.

**Comment 2: nothing invites a challenge.** Adding "push back where I'm vague" permits Cowork to act as a good recruiter would, noticing that "strong communicator" has to be turned into a testable signal.

**Comment 3: undecided items have nowhere to go.** Request "what's still open for the recruiter" as its own list. Unsettled comp bands or location flexibility then stay out of the spec and land on a short list for the live sync.

**Suggested replacement**, which is the recommended Cowork prompt for opening a role:

```
I'm opening a new role on my team. Walk me through the intake: what this person will own, the must-have versus nice-to-have skills, the level and reporting line, and what good looks like at 90 days. Push back where I'm vague. Then write the role spec in our standard format and list what's still open for the recruiter.
```

**Optional improvements.** Append "flag anything you're not confident about" so that your review starts at the uncertain spots. You can also place an example you like in the working folder, the folder on your machine that Cowork is pointed at, and Cowork matches its structure and voice.